The web search tool and the MCP connector both reached the Claude API in May 2025, about two weeks apart. The web search tool launched on May 7, 2025 and allowed Claude to access up-to-date information from the web. The MCP connector launched on May 22, 2025 as a beta, and it allowed developers to connect to remote MCP servers directly from the Messages API.